# Teardown and upgrades in Zoom Probe SDK integrations

Two moments in the life of a Zoom Probe SDK integration receive special attention in the Zoom plugin's Probe SDK runbook, a preflight checklist in Anthropic's knowledge-work-plugins GitHub repository. One is the end of a diagnostic run. The other is a move to a new SDK version.

The end of a run is governed by ordering and explicitness. Active diagnostics should always be stopped before page unload or navigation. A snapshot of the final report should be persisted before cleanup takes place. Media streams are to be managed openly, and the runbook names `releaseMediaStream` as the way to keep the stream lifecycle explicit. While a run is still in progress, the stats callback should stay lightweight so that it does not block the UI thread.

Upgrades raise a different problem, which the runbook calls drift: API and option naming in the Probe SDK can change by version. Its remedy is to validate names against the current Probe SDK reference. On each upgrade, a developer should re-check renderer option naming and report field names. Assumptions about browser compatibility should also be re-checked against current docs.

Both topics touch the final report. The runbook's fast decision tree attributes a report schema mismatch to version drift between the docs and the installed package. An incomplete network diagnostic is a separate symptom with a separate diagnosis, namely a timeout, domain or config mismatch.